**Several reasons to lapse, one value reported**

Suppose an accepted risk on an automatic control has reached its end date, and the check now fails on a different value from the one that was accepted. Both conditions stop the attestation's effect, but the Claude Compliance API Security posture endpoint reports only `setting_changed`, the `state` that also covers an accepted risk already recorded as ended. A passing check, with no risk left to accept, takes priority over both and is reported as `check_passing`. The arrival of the end date shows as `review_due` only when neither of the other two reasons applies.